Priya maintains hand-written C# code in the GitHub repository anthropics/anthropic-sdk-csharp, the official Anthropic SDK for C#. She keeps seeing the same mistake in pull requests and wants it written down where reviewers will look for it.

That place is REVIEW.md, which holds the repository's code-review instructions. It sorts its rules into two kinds: issues to report as Important, alongside functional bugs, and issues not to report.

Where Priya edits matters, because a generator writes most of the file. Rules for reviewing the repository's hand-written code go in the part headed "This repository's own rules", which has its own list of items to report as Important and its own list of items not to report. Her rule goes there. A change anywhere else in REVIEW.md belongs in the generator.